Financial Analysis is the section of the `strategic-brief` slash command that is produced via the `financial-analyst` subagent in Anthropic's claude-cookbooks chief of staff agent, a Claude Agent SDK example. It is asked to cover the cost or investment required, ROI (return on investment) and payback period, the impact on runway and burn rate, and financial risks with their mitigation.

```markdown
## Financial Analysis (via financial-analyst)
- Cost/investment required
- ROI and payback period
- Impact on runway and burn rate
- Financial risks and mitigation
```